**Q: An employee came back after some time away, and Claude for Government shows them "Account deactivated" when they try to sign in. Should I add a routing rule for them?**

A new rule isn't the fix for this page. Routing rules decide which organization a person joins, while **Account deactivated** means that the person's account or their directory entry is deactivated. Either one can be the cause.

The administrator's remedy is to reactivate the person. If you can't reactivate them yourself, contact your Anthropic representative.